A clinical professor is torn: the waitlist argues for letting AI produce drafts, while her teaching goals argue for making students write them. Anthropic's legal-clinic plugin handles this with the pedagogy dial, which controls how much the skills do and which the cold-start interview calls the most important setting. The question comes after the supervision choice and has three options: Guide, Assist and Teach.

Her answer is written to the practice profile, which takes one of three values:

```
pedagogy_default: assist | guide | teach
```

If the supervisor doesn't pick, the value is `guide`. She does not have to resolve the tension for every kind of document during setup. The interview asks only for a default, and she can later set the dial per document type with `/legal-clinic:build-guide`.